Tomás clicks the Claude Code button in IntelliJ IDEA and gets a notification reading "Cannot launch Claude Code". He knows he installed the command-line tool last week, since he has started it by typing its full location by hand.

The Claude Code plugin for JetBrains IDEs raises that notification when the `claude` command isn't on the PATH, the list of directories searched for programs. When the CLI is installed in a place the IDE can't find, the plugin's **Claude command** setting solves it. Tomás opens **Settings → Tools → Claude Code [Beta]** and enters the full path of his installation in **Claude command**. If his copy lives in `/usr/local/bin`, the value is:

```text
/usr/local/bin/claude
```

Someone who sees the same notification and never installed the Claude Code CLI needs to install it first, because the plugin doesn't bundle one.